Model support for MCP tunnels on Claude Platform, the research preview for calling private Model Context Protocol (MCP) servers, covers twenty model IDs across five families:

- Fable: `claude-fable-5-2`, `claude-fable-5-1`, `claude-fable-5`
- Mythos: `claude-mythos-5-2`, `claude-mythos-5-1`, `claude-mythos-5`, `claude-mythos-preview`
- Opus: `claude-opus-5-6`, `claude-opus-5-5`, `claude-opus-5`, `claude-opus-4-8`, `claude-opus-4-7`, `claude-opus-4-6`, `claude-opus-4-5-20251101`
- Sonnet: `claude-sonnet-5-6`, `claude-sonnet-5-5`, `claude-sonnet-5`, `claude-sonnet-4-6`
- Haiku: `claude-haiku-5-5`, `claude-haiku-4-5-20251001`